An AWS-based team might expect every audit record for its Claude usage to land in CloudTrail. Records of Anthropic employees viewing content sent through Claude Platform on AWS go elsewhere: they are generated within Anthropic's Compliance API and are read from its Activity Feed. These are Access Transparency events, with activity type `anthropic_access` for a human view, and CloudTrail is not their destination.